A contract bookkeeper juggles six clients a day. She forgets to start the clock, sometimes records an hour against the wrong job, and at month end has to turn all of those hours into bills. She would like to handle these chores in the same Claude conversation where she does her other work.

With the Harvest plugin for Claude, she can start and stop a timer as she moves between clients, and she can log time or correct it when an entry is missing or wrong. The plugin also lets her check a project budget or a time report, and list or draft invoices from tracked work. Each of these actions runs as her, the signed-in person, and reaches only what her Harvest role and permissions allow.